A volunteer-scheduling nonprofit's developer hits a Slack configuration for Claude that her code can't edit. She messages the person who manages the channel, who finds that he can't make the full change either.

When the Claude Tag API (beta, Claude Enterprise only) can't change a Bundle's contents, meaning its instructions, repositories, plugins, credentials, and domain entries, the change has to happen in claude.ai. This applies to the on-call Bundle, Bundles with an unsupported attachment, and a channel's own Bundle. Roles there differ:

* Organization owners and Claude Tag admins create, edit, and delete Bundles.
* Only an organization owner can delete a Bundle that a channel rule applies, that is, one applied to channels by name.
* Channel managers and on-call members can make limited changes, and only to some Bundles.

Her request should go to an owner or Claude Tag admin, and to an owner specifically for deleting a rule-applied Bundle.